**Questions that point a moderation project toward Claude**

Does the moderation system have to launch cheaply and fast? Must it grasp meaning and still decide quickly? Is consistency across policy decisions required, and will the policies evolve? Do decisions need reasoning that people can interpret? Will content arrive in several languages that should not each require their own model, or in more than one type of media? These questions cover the seven indicators that favor a large language model such as Claude over traditional machine learning or a rules-based approach.